Your code began a deploy, the connection dropped, and the call still has no result when you return. Launching the deploy again is the wrong response in a Claude Managed Agents session with async tools (beta). Deliver the result when it's ready, or, if the work is gone, answer with an error result that reports an unknown outcome. Knowing which calls are in this position takes a record, kept by the client, of the calls it started.